**What exactly gets charged against `task_budget.total`? Bytes on the wire?**

No. A task budget on the Claude API is an advisory token allowance for one agentic loop, set as `task_budget` inside `output_config`. The feature is in beta, needs the `task-budgets-2026-03-13` header, and works on supported models such as `claude-opus-5-6`. It is measured from the model's side: whatever Claude sees is what counts. That means its thinking, the tool calls it emits, the tool results it reads and the text it writes. How large your request body is plays no part in the calculation, so a huge payload made mostly of repeated history can cost the budget very little. You also can't read the countdown back, because the response `usage` object carries no `task_budget` information.